Two colleagues compare notes. One keeps a file for each lawsuit her company faces; the other works straight from a set of documents. Both ask where the assistant learns what their case turns on before it ranks events by importance.

In the chronology skill of the litigation-legal plugin, part of Anthropic's claude-for-legal repository, the answer depends on the mode. Significance tags (🔴 Key, 🟡 Relevant, ⚪ Background) are assigned against the case theory, so the skill tells Claude to read the pivot fact and key facts first. In `--matter` mode, these come from the matter's `matter.md` file:

```
~/.claude/plugins/config/claude-for-legal/litigation-legal/matters/[slug]/matter.md
```

In `--documents` mode, they come from the `## Case theory` section of the configuration. The first colleague should therefore check `matter.md`, and the second should check `## Case theory`, because that is what the tags are measured against.